On a fresh laptop, a developer supporting a research desk needs to get plotting working before any numbers arrive. Step 1 of Task 4 (Chart Generation) in the initiating-coverage skill, from Anthropic's anthropics/financial-services repository, sets up the environment. It installs five libraries with one command:

```bash
pip install matplotlib seaborn pandas numpy plotly
```

The Python script then opens with these lines:

```python
import matplotlib.pyplot as plt
import seaborn as sns
import pandas as pd
import numpy as np
from matplotlib.patches import Rectangle
import warnings
warnings.filterwarnings('ignore')
```

The header imports matplotlib.pyplot, seaborn, pandas and numpy under short aliases, and brings in `Rectangle` from `matplotlib.patches`. Its call to `warnings.filterwarnings('ignore')` silences warnings. plotly is installed but does not appear among the header's imports. The developer can prepare the machine with this, though chart generation itself starts only once Tasks 1, 2 and 3 are complete.